**I'm new to govtech and keep hearing that AI reviewing regulations can save people real money. Has Vulcan Technologies shown any concrete result?**

Anthropic's November 2025 article on YC startups building with Claude Code reports one for Virginia. It says Vulcan's AI-powered regulatory analysis helped reduce the average price of a new home in the state by $24,000, saving Virginians over a billion dollars annually. The analysis did this by identifying regulatory requirements that were redundant or duplicative. The article notes that more than 400 years of regulatory buildup left Virginia with one of the most nuanced and complex codes in the U.S.